**Covering a ski resort through the off-season**

A guest-FAQ chatbot stops charging a ski resort's Claude organization in April, answers the summer trickle of questions as a courtesy, and expects the resort back in November. The developer planned to recreate the resort's record each winter.

Linked billing, part of the Claude Platform OAuth beta, makes that unnecessary. Unlinking leaves the resort's user profile in your organization, where the Claude Console labels it **Unlinked**. During the summer, requests sent with `bill_to: "self"` serve the resort at your own cost.

In November, send the resort to approve again using the same profile ID (`uprof_…`). The connection has already ended, so no unlink step comes first. A fresh profile would be a mistake, because it would divide the resort's usage history between two records.